The competitive-brief skill in Anthropic's product-management plugin supplies win/loss interview questions. For wins, the interviewer asks what problem the customer was solving, what alternatives they evaluated (which reveals the competitive set), why they chose us, what almost made them choose someone else, and what we would need to lose for them to reconsider. For losses, the questions cover the problem being solved, what the prospect chose and why, where our product fell short, what we could have done differently, and whether and under what conditions they would reconsider us.